**Q: How did a GitHub issue turn into committed code in the re:Invent 2025 coding agent demo?**

The CLAUDE.md in Anthropic's archived riv2025-long-horizon-coding-agent-demo repository described the route in a status note dated 2026-02-26, which called the end-to-end pipeline "fully operational". A GitHub issue carrying a rocket reaction triggered the agent by way of the issue-poller and then the agent-builder workflow. The AWS Bedrock AgentCore container started, cloned the repository and ran the Claude SDK against Bedrock. The agent then generated code and committed it to the `agent-runtime` branch, and a post-commit hook pushed those commits. That status is the project's own report as of that date, and the repository is no longer maintained.